# Worked example: growing a tracing middleware in the Anthropic PHP SDK

The goal is to tag each Claude API request from a PHP application with a trace ID, and to have a place where responses and options can be examined. In the Anthropic PHP SDK this is a job for middleware, code that wraps each HTTP request.

```php
use Anthropic\Middleware;
use Anthropic\RequestOptions;
use Psr\Http\Message\RequestInterface;
use Psr\Http\Message\ResponseInterface;

final class TracingMiddleware implements Middleware
{
    public function handle(
        RequestInterface $request,
        \Closure $next,
        ?RequestOptions $options = null,
    ): ResponseInterface {
        $response = $next($request->withHeader('x-trace-id', bin2hex(random_bytes(8))));

        // Inspect $response here.

        return $response;
    }
}

$client = new Client(requestOptions: ['middleware' => [new TracingMiddleware()]]);
```

**The header.** `withHeader` adds `x-trace-id`, and `$next` carries the changed request through the remaining chain to the network.

**The optional parameter.** `$options` holds client-level and call-level settings merged together, and gives access to options like `fallbackState`. The class never writes to it, since other middleware and later retries of the request see the same object. The SDK always fills the third position, so that slot can't serve any other purpose.

**The inspection point.** Failures reach the comment line too. A 4xx or 5xx status comes back from `$next` as an ordinary response, and typed exceptions are thrown only once the chain has finished. The middleware could return a replacement there.

**If the inspection reads the body.** The SDK still has to decode it afterwards, so the code must rewind the body or return `$response->withBody(...)` with a fresh one. Streaming responses are off limits for reading, because their bodies can't be rewound.